**How to stage and launch v0 with launch-your-agent**

These are the instructions that Anthropic's launch-your-agent Claude Code skill gives Claude for moving an approved design onto Claude Managed Agents.

*Prepare everything that needs no key.* During the Stage step, Claude validates the payloads, writes the resumable launch sequence along with `LAUNCH.md`, and runs an `ant`/curl check, all before an API key is available. The founder spends this time gathering the credentials listed in the design brief: the API key, plus a connector token or webhook if the agent uses one.

*Get the key in with the least effort.* Claude looks at the shell environment first. If the key is already set there, it does not ask. If it is missing, Claude pre-creates the file `my-agent/.env` with restricted permissions:

```bash
chmod 600 my-agent/.env
```

The founder then opens that file by its absolute path and pastes the key into it. The key never goes into the chat.

*Choose the model at launch.* The pick is deferred until this moment and goes to the newest Opus-class model. From that point on, Claude shows the model's full slug.

*Create the objects in order.* The environment comes first, then the agent, then the session, and finally the outcome kickoff, which starts the work against the rubric that defines "done". The kickoff uses eval case 1, the first test case from the interview. Claude watches the event stream and hands the founder the Console link for the workspace that the API key belongs to.